The smallest valid request for a new Claude Managed Agents session answers two questions: which agent runs, and which environment (container template) it uses. A readable name (`title`), attached files or repos (`resources`), opening events (`initial_events`), credentials (`vault_ids`), a spend cap (`budget`), asynchronous tool calls (`async_tools`) and custom key-value pairs (`metadata`) can all be left out. What remains is `agent`, given as a string or object, and the string `environment_id`. In Python, through the beta namespace:

```python
session = client.beta.sessions.create(
    agent=AGENT_ID,
    environment_id=ENVIRONMENT_ID,
)
```